**How to load a dataset into `ContextualVectorDB` (Python)**

`ContextualVectorDB` comes from the Claude Cookbook guide "Enhancing RAG with Contextual Retrieval" (September 13, 2024). It builds on the guide's plain `VectorDB` and adds one thing at ingestion: Claude writes a short context for each chunk of the whole dataset before embedding.

**1. Provide two API keys.** The constructor is `__init__(self, name, voyage_api_key=None, anthropic_api_key=None)`. A key left as `None` is read from `VOYAGE_API_KEY` or `ANTHROPIC_API_KEY`. The class creates an `anthropic.Anthropic` client, which receives document text to generate contexts, and a `voyageai.Client`, which receives chunk text to embed.

**2. Name the database.** The `name` argument sets the storage path, `./data/{name}/contextual_vector_db.pkl`.

**3. Load the data.**

```python
db = ContextualVectorDB("my_contextual_db")
db.load_data(dataset, parallel_threads=4)
```

The value of `parallel_threads` defaults to 1 and is passed to `ThreadPoolExecutor(max_workers=parallel_threads)`. Finished chunks are gathered with `as_completed`, and a `threading.Lock` protects the four running token counts named `input`, `output`, `cache_read` and `cache_creation`.

**4. Know which path `load_data` takes.** It checks three cases in order:

- Embeddings and metadata already sit in memory: it prints "Vector database is already loaded. Skipping data loading." and returns.
- The pickle file exists: it prints "Loading vector database from disk." and loads that file.
- Neither holds: it contextualizes every chunk, embeds the results and saves the database.

Only the third case makes Claude requests, so rerunning the same code with the same `name` reuses the saved work.